**A dropped connection on the first request of a Claude turn**

When the opening request of a turn loses its connection midway, the fix is the error recovery approach for streaming messages. Resuming isn't possible there. The response never reached its end, and the end is the only point at which a token is sent. That timing is a property of the resumption token in Resumable Messages, the beta feature on Claude Platform.